# Decision guide: who needs to act when Claude Tag setup is blocked

Setting up Claude Tag, which brings `@Claude` to Slack, involves roles on both the Claude side and the Slack side. Match what you see to the person who can fix it.

**You see a page titled Set up Claude Tag with View setup guide and Go to chat buttons.** At `claude.ai/admin-settings/claude-tag`, this page appears when the signed-in account can't run setup.

- On a personal account (Free, Pro, Max, or Ultra), start a Team or Enterprise plan first.
- Inside a Team or Enterprise organization, ask an Owner to run setup.
- When a workspace switcher is on the page, your account is also a member of another Team or Enterprise organization. Switch to that one and retry.

**`@Claude connect` answers "Only Slack workspace admins (or Enterprise Grid org admins) can link this workspace to a Claude organization…".** Find a Slack workspace admin or a Grid org admin. Only those roles can obtain the pairing code that links the workspace to your Claude organization.

**Claude says "Claude Tag has been turned off for your Claude organization…".** Go to an Owner. The **Enable Claude Tag in Slack** switch is off, and an Owner turns it on at `claude.ai/admin-settings/claude-tag`.

**Claude says "Claude in Slack is not available for your organization" or "Claude isn't available for organizations with restricted compliance settings."** Contact your account team. The paired Claude organization has a restricted compliance configuration, such as Zero Data Retention (ZDR), that Claude Tag can't run under, and no setting lifts the restriction.